Get Federation Issuer and Update Federation Issuer are two Claude API endpoints that act on a single issuer and share a path. The placeholder `{federation_issuer_id}` identifies the issuer.

```
GET  /v1/organizations/federation_issuers/{federation_issuer_id}
POST /v1/organizations/federation_issuers/{federation_issuer_id}
```

GET retrieves the issuer, and POST updates it. Each call requires an OAuth access token with the `org:admin` scope, and an Admin API key is not accepted.